**Enterprise Grid organization-level installs and Slack Connect**

An organization-level install puts Claude Tag in place for a whole Slack Enterprise Grid organization instead of workspace by workspace. With that kind of install, Claude doesn't answer in a Slack Connect channel (one shared with another company) if none of your own workspaces hosts the channel. The limit applies even after you have turned Claude on in Slack Connect channels, and Claude posts no notice to explain it.